Quarterly access reviews at a hotel group need a list of every role that Anthropic can use in the bucket behind a Claude-based concierge app. A junior engineer searched IAM by eye, found five, and wonders whether any are missing.

Two are. The Enterprise Frontier Safeguards (EFS) CloudFormation template for a customer-held Amazon S3 bucket creates seven IAM roles, and the stack publishes one output for each role's ARN:

- `IngestRoleArn`, for writing retained data
- `ReadRoleArn`, for reading it
- `MaintenanceRoleArn`, for maintenance
- `MediaErasureRoleArn`, for erasing media
- `VerifyRoleArn`, for "Test setup" and later checks
- `TranscriptsRoleArn`, for transcripts
- `ReviewRoleArn`, for review files

Reading those seven outputs gives the review its full set of roles from this stack. The stack in question is the one created from the **Connect storage** dialog box's file, since the documentation's copy of the template is for review only.